Resolve is the flagship product of IFS Nexus Black, a builder of AI-powered software for industrial companies. It is an AI assistant built on Claude, Anthropic's model, and it works alongside engineers on transmission poles, in engine rooms and out in the field. Anthropic's customer story calls Resolve the first major product to come out of IFS Nexus Black's work with Anthropic.